**What's in `usage` on the Agent SDK ResultMessage? Looking for cache and web search counts.**

Both are there. In the output of the Claude Cookbook "Hosting your agent" notebook (May 22, 2026), the `usage` object of the Claude Agent SDK `ResultMessage`, the final summary of a run, contained:

- Token counts: `input_tokens`, `output_tokens`, `cache_creation_input_tokens` and `cache_read_input_tokens`.
- `server_tool_use`, with `web_search_requests` and `web_fetch_requests`.
- `cache_creation`, split into `ephemeral_1h_input_tokens` and `ephemeral_5m_input_tokens`.
- `service_tier`, `inference_geo`, `iterations` and `speed`.

In the notebook's post-restart summary run on `claude-sonnet-4-6`, all the cache counts and both web request counts were 0, and `service_tier` and `speed` were both `"standard"`. The dollar figure, `total_cost_usd`, is a top-level field of the `ResultMessage`, outside `usage`.